A staffing coordinator is about to interview a group of warehouse applicants with an AI interviewer. One applicant asks which message to look for in a crowded inbox, and another asks whether everyone shares the same link.

With Tracy AI Interviewer, Qode's plugin in the Claude marketplace, both questions have short answers. Each participant gets a private link by email, and the email comes from tracy@qode.world. The coordinator can tell applicants to search their inbox for that address. Tracy AI Interviewer runs one-to-one AI video and audio interviews, and each person receives a link of their own. On the coordinator's side, the plugin shows a preview of who will receive what before sending anything, and it acts only after the coordinator confirms.